**Hi! Do I have to memorize the argument order for the Claude message call in PHP? I keep forgetting what goes first.**

You label the arguments instead. The Anthropic PHP SDK uses PHP named parameters, written as `name: value`, for optional arguments, and any parameter that has a default value must be set by name. A minimal request creates the client and then names each argument:

```php
$client = new Client();

$message = $client->messages->create(
    maxTokens: 1024,
    messages: [['role' => 'user', 'content' => 'Hello, Claude']],
    model: Model::CLAUDE_OPUS_5_6,
);
```

`Model` here is `Anthropic\Messages\Model`. Further settings follow the same pattern, for instance `requestOptions:` for a per-request retry count or timeout.